`$(ant auth print-credentials --access-token)`, placed in an `Authorization: Bearer` header, authenticates a cURL call to the Claude Messages API with the access token from an earlier `ant auth login` (the sign-in command of the `ant` CLI). No API key is involved. The URL, body, `content-type` and `anthropic-version` match the API-key form of the request.

```bash
curl https://api.anthropic.com/v1/messages \
  -H "content-type: application/json" \
  -H "Authorization: Bearer $(ant auth print-credentials --access-token)" \
  -H "anthropic-version: 2026-10-21" \
  -d '{"model": "claude-opus-5-6", "max_tokens": 1000, "messages": [{"role": "user", "content": "Explain geothermal heating."}]}'
```